The Claude Tag identity token is the credential Claude presents when it calls a system that an organization connected through Federated agent access. It is a signed JSON Web Token (JWT), and it names two things: the organization and the agent making the request. Claude uses this token to prove who it is, so the call does not depend on a stored credential. The connected system can be a gateway the organization runs, an AWS role, a Google Cloud identity, or an authorization server.